The creator of an escape-room hint bot sells it to another studio, saved conversations included. The buyer resumes those chats with its own Claude Platform account, which has no link to the seller's. Every call succeeds, but the bot no longer draws on what it had worked out about each team's progress.

The cause is account binding on Claude Sonnet 5.5. A `thinking` block, which holds the model's reasoning for a turn, stays with the account that produced it or an account linked to that one. When any other account sends the block back, it is dropped before the model sees it, and the request still goes through.

To keep Claude Sonnet 5.5's reasoning, continue each conversation from the producing account or a linked one. Blocks from earlier models are not affected, so this restriction does not touch the studio's older chats recorded on Claude Sonnet 5.